**Can the stream I already read tell me the spend so far?**

*My app consumes a Claude Managed Agents session stream to show messages. I assumed that token and cost totals are only available by fetching the session separately. Is a second request unavoidable?*

You can skip it. The session stream includes a `session.usage` event, and the same event is kept in the event history, so polling the session for totals is unnecessary.

Each `session.usage` event carries a cumulative snapshot. It contains the `usage` object (token counts, server tool use, active time and list cost), plus the session's `budget` if the session has one. In C# and Go those are `Usage` and `Budget`. Expect the event on idle transitions, not continuously. Managed Agents is a beta feature that requires the header `managed-agents-2026-04-01`.